**Decision guide: planning Zoom usage reports by time horizon**

The questions below draw on the Zoom plugin's Minutes Calculation for Billing guide in the anthropics/knowledge-work-plugins repository. Participant-minutes, the Zoom Video SDK billing unit, are the sum of each participant's session duration.

**Do you need Video SDK session data?** The guide says Session Quality API data is retained for 30 days, so collect it within that window.

**Do you need meeting history or participant detail?** The Zoom Reports API keeps meeting data for 12 months. Its participant data is kept for only 1 month, so participant reports have the shorter deadline.

**Are you comparing calendar months?** The guide's `getUsageDashboard()` example shows the date handling. It derives a 1-based month and that month's length, then steps back one month, moving from January to December of the prior year:

```javascript
const month = now.getMonth() + 1;
const daysInMonth = new Date(year, month, 0).getDate();

const prevMonth = month === 1 ? 12 : month - 1;
const prevYear = month === 1 ? year - 1 : year;
```

A previous-month lookup can cover dates more than 30 days old, which matters when checking it against the retention periods above.

**How should times be recorded?** Store them all in UTC, which is the guide's advice for accounting for time zones.

**Which cost practice fits your goal?** The guide offers four. To catch unusual spikes, monitor daily usage and set alerts. To learn which features consume the most minutes, track by use case. To optimize session duration, encourage efficient meetings. To find inactive participants, review participant patterns.